A member of a Claude Team or Enterprise organization who has built or uploaded a plugin in Customize has two ways to get it to others. To reach a few named colleagues, or a group on Enterprise, while keeping control of the plugin, the member shares it. To let anyone in the organization install it, and to accept that the organization will manage it afterward, the member submits it to the organization's library. That second route is called publishing.